An online tutoring company wants a grader that checks competition-level mathematics proofs line by line. The lead developer assumes the hardest problems call for the strongest model and plans to begin there.

On Claude Platform, the better starting point for most workloads is Claude Opus 5.6 (`claude-opus-5-6`). The team should build evals, meaning a fixed set of proofs with known verdicts, and run them on Claude Opus 5.6. If scores disappoint, the first move is to raise the effort setting and test again.

Only when evals at higher effort still fall short is it time for Claude Fable 5.2 (`claude-fable-5-2`). That model is the current Fable and Anthropic's most capable model open to all customers. It is intended for demanding reasoning and long-horizon agentic work, which describes a difficult proof that survives the Opus tests ungraded.